**I've built `/etc/claude-desktop-ssh.new` on our Claude Desktop SSH host. How do I put it in place, and do I lose the old folder?**

You keep the old folder, which becomes `/etc/claude-desktop-ssh.old`. Run these three lines as root in a terminal on the host:

```bash
test -d /etc/claude-desktop-ssh.new &&
mv -fT /etc/claude-desktop-ssh /etc/claude-desktop-ssh.old &&
mv -fT /etc/claude-desktop-ssh.new /etc/claude-desktop-ssh && echo swapped
```

A successful run prints `swapped`. Afterward, restart any container or sandbox into which the folder is mounted. Anthropic's warning about lost turns applies to this repair, so read it before you begin. Don't swap at all if the commands that build the new folder printed `these lines are not for this kind of /etc`.